To connect the merchant agent in Anthropic's `commerce-agents` repository to a particular store on the Messages API, a deployment supplies its `MerchantBackend`, the path to the agent's skills, and a brand name wrapped in `MerchantAgentConfig`. A `commerce_common.memory.MemoryStore` can be added as `memory_store` and a client as `client`, but either may be left out. These values go to the constructor of `MerchantAgent` from the `merchant_agent_runtime` package, shown here without the optional pair:

```python
from pathlib import Path

from merchant_agent import MerchantAgentConfig
from merchant_agent_runtime import MerchantAgent

agent = MerchantAgent(
    backend=your_backend,
    skills_dir=Path("merchant-agent/skills"),
    config=MerchantAgentConfig(brand_name="Your Store"),
)
```